One engineer's usage looks odd to Priya, a security analyst at a retailer, and she wonders whether a homemade script is reusing that engineer's sign-in token instead of Claude Code.

The place to look is the audit log of Claude apps gateway. Its `inference` audit events are JSON records that note which upstream served each request, and they carry a `user_agent` field. Priya pulls that developer's `inference` events and reads the field. Claude Code and Claude Desktop send a value that starts with `claude-cli/` or contains `Claude/`, so any other value points to another program. This check requires Claude Code v2.1.340 or later on the gateway server.

A familiar value doesn't clear the token. A program can send the same `user_agent` as Claude Code, and the gateway can't verify which program is signing in.